**Comparison: the three files behind `/matter-close`**

When the matter-close skill of the litigation-legal plugin (in Anthropic's claude-for-legal GitHub repository) closes a litigation matter, it loads three files under `~/.claude/plugins/config/claude-for-legal/litigation-legal/matters/`. In these paths, `[slug]` stands for the matter's identifier.

| File | Why it is loaded |
|---|---|
| `_log.yaml` | To find the matter's row |
| `[slug]/matter.md` | To refer to the intake context |
| `[slug]/history.md` | To receive the final entry |

The log and the history file record the close in different ways. `_log.yaml` takes short structured fields on the existing row:

```yaml
status: closed
closed: [YYYY-MM-DD]
outcome: [resolution-type]
final_cost: [dollar amount]
last_updated: [today]   # close is the last touch; record it
```

All of the row's earlier fields are kept, and the row itself is not deleted. The matter's folder remains as well. What changes is visibility: `/portfolio-status` filters the closed matter from its active rollups.

`history.md` takes a narrative instead. The skill appends an entry headed with the date and "Matter closed: [resolution-type]". It sets out what happened and on what terms, the final cost with any structural terms, a comparison with the initial exposure range in `matter.md`, reserve accuracy where applicable, the lessons, and a related document.

That last line depends on the user. The skill asks for the path to a settlement agreement, final order or dismissal if one is available, but does not require it, so the entry names a related document only when one was provided.